**Is the Mythos preview model left out of structured outputs?**

*Hi all. I've got one script on `claude-mythos-preview` and another on `claude-fable-5`. My guess was that a model with "preview" in its name wouldn't handle schema-constrained responses. Am I wrong, and what about Fable?*

Both of your models are supported. Structured outputs, the stable Claude Platform feature that makes Claude's response follow a JSON schema sent with the request, work on four Mythos models: `claude-mythos-5-2`, `claude-mythos-5-1`, `claude-mythos-5` and `claude-mythos-preview`. They also work on three Fable models: `claude-fable-5-2`, `claude-fable-5-1` and `claude-fable-5`. Either script can send a schema and use it to turn unstructured text, such as an invoice, into fields that code can read.